A help-desk technician at a law firm, Anders, gets a ticket asking him to fix a partner's phone configuration. He is unsure which part of the person's Zoom Phone record holds what he must change.

The Zoom Phone API splits this across three paths, each readable with `GET` and updatable with `PATCH`. The reference file `phone.md` in the Zoom plugin for Claude names the operation IDs:

```
GET   /phone/users/{userId}                         phoneUser
PATCH /phone/users/{userId}                         updateUserProfile
GET   /phone/users/{userId}/settings                phoneUserSettings
PATCH /phone/users/{userId}/settings                updateUserSettings
GET   /phone/users/{userId}/policies/{policyType}   GetUserPolicyDetails
PATCH /phone/users/{userId}/policies/{policyType}   updateUserPolicy
```

The bare user path holds the profile, `/settings` holds the profile settings, and `/policies/{policyType}` holds a user policy chosen by its type. Anders can read each with `GET` to find the relevant value, then send `PATCH` to the same path.